The dashboard of a bulk catalog-cleanup service shows something odd. One worker stopped for lack of budget, a second worker carried on a little longer, and the job as a whole reports that it is waiting for input. The developer suspects the spending limit is broken.

This is how Claude Managed Agents (beta) behaves in a multiagent session, where each agent works in its own thread and all threads share one session budget. As that cap is reached, threads pause individually, each with `stop_reason: budget_reached`. They do not halt in unison: one may already be paused while another completes the request it had in flight. Priority matters at the session level too, where a thread waiting on `requires_action` outranks the budget cap. For an accurate dashboard, the developer reads `stop_reason` on each `session.thread_status_idle` event and tracks paused threads one by one.